**Held idle sessions in Claude Desktop can be deleted without warning after December 17, 2026**

Idle sessions that a retention hold has preserved in Claude Desktop become subject to permanent deletion by the retention periods once the hold is ignored. For v4.16336.0 and later, that begins at 12:00 PM PT on December 17, 2026, and no in-app warning tells users. Rebuilding a device profile from the new policy templates also loses the hold, since neither the templates nor the configuration reference include it any longer, so the retention periods should be set first. The key, deprecated in the 2026-11-03 release, is `sessionRetentionHold`.